**Q: How do I point a Claude Code plugin at a hosted MCP server that streams events, and where does my API token go?**

Use the SSE type. SSE stands for Server-Sent Events: Claude Code reaches the hosted Model Context Protocol (MCP) server over HTTP, and the server streams using server-sent events. The basic configuration in the plugin-dev mcp-integration reference is:

```json
{
  "hosted-service": {
    "type": "sse",
    "url": "https://mcp.example.com/sse"
  }
}
```

Custom headers go in an optional `headers` object. For token authentication:

```json
{
  "service": {
    "type": "sse",
    "url": "https://mcp.example.com/sse",
    "headers": {
      "Authorization": "Bearer ${API_TOKEN}"
    }
  }
}
```

Other headers fit the same object, for example `"X-Client-ID": "${CLIENT_ID}"`.